Kwame reviews database migrations that Claude Code proposes in VS Code. The conversation text is comfortable, but the before-and-after code comparisons are too small, and he would like code samples to appear in his favorite monospace typeface.

Two VS Code settings style the code portions of the Claude Code extension's chat panel:

- `chat.editor.fontSize` sets the size of diffs, in pixels. When the extension's **New Look** setting (`claudeCode.newLook`, which changes the panel's design) is on, a size Kwame sets here also applies to code blocks and tool output. It requires Claude Code v2.1.300 or later.
- `chat.editor.fontFamily` sets the font of code blocks and tool output.

Searching VS Code's settings for `chat font` is the way to reach them. Like the other chat font settings, they also style VS Code's built-in chat.